**Q: I'm only rewording our PTO section. Surely a one-section edit stays in that section, so why would the employment-legal plugin need a whole skill for it?**

An edit often reaches further than one section, and PTO (paid time off) happens to be the example that the `handbook-updates` skill in Anthropic's employment-legal plugin uses to explain its purpose. In the skill's words: "Change the PTO policy and you've affected the final pay calculation, the leave policy cross-reference, and three state supplements." State supplements are the state-specific additions that modify handbook sections. The skill calls these knock-on consequences ripple effects, and its aim is to find the ripples before they become inconsistencies between parts of the handbook.